`google-sheets-budget-forecasting` is a skill in the Claude marketplace plugin Google Sheets Skills - Automations.app, made by Automations.app. Its listing gives its purpose as follows: "Build transparent Google Sheets forecasting, budget pacing, and scenario models." Three kinds of model are named there, namely forecasting, budget pacing and scenario models, and all of them are described as transparent.